A finance analyst has pages of table definitions and company policy that Claude should consult on some tasks but not on all of them. He is adding a skill to a Claude Code plugin and does not want its main file, `SKILL.md`, to swell.

The skill-development skill in Anthropic's plugin-dev toolkit points to the `references/` directory. It holds documentation meant to be loaded into context as needed to inform Claude's process and thinking. Listed use cases are database schemas, API documentation, domain knowledge, company policies and detailed workflow guides. Its examples include `references/finance.md` for financial schemas, `references/policies.md` for company policies and `references/api_docs.md` for API specifications.

The stated benefit is that `SKILL.md` stays lean, because reference files are loaded only when Claude determines they are needed. The analyst's definitions and policies would each go in a file there.